A response can overrule its own status code on the question of retrying, and it can name the delay as well. In the beta Anthropic Rust SDK for the Claude API, a 5xx response marked `false` is not retried despite its status, because the SDK goes by the `x-should-retry` header whenever it is present. As for timing, the fallback is a short exponential backoff, replaced by the duration in the `retry-after` header when the response carries one.